A private equity associate is about to copy revenue figures from a public company's filing into a model set up in dollars. A colleague stops him and asks whether he has confirmed what money the company actually reports in.

The 3-statement-model skill's SEC Filings Data Extraction Reference, in the model-builder plugin of Anthropic's anthropics/financial-services repository, says to identify the reporting currency before extracting any data. It names three places to look: the cover page or header, the statement headers (for example, "in thousands of U.S. dollars"), and Note 1, the Summary of Significant Accounting Policies.

Once the currency is known, the model's currency is set to match the filing and the choice is documented in the Assumptions tab. This holds for non-USD filings too. If the company reports in euros, the associate adapts the model to euros to match.